**Q: Vendor questions seem routine. I assume the legal-response skill in Anthropic's legal plugin only escalates them if the vendor is threatening to sue?**

No, its list is wider than that. A vendor threatening litigation or termination is one of five vendor-specific escalation triggers, the conditions under which the skill tells Claude not to generate a templated response. The other four apply when the question involves a dispute or potential breach, when it involves regulatory compliance and not just contract terms, when the response could create a binding commitment or waiver, and when the response could affect an ongoing negotiation. These triggers cover inquiries run as `/legal-response vendor` or `/legal-response vendor-question`, alongside the universal triggers that apply to every category.